**Design note: two ways to reduce a bulky tool result to one line (Claude API, Python)**

A claims agent needs precedent data from `search_precedents`, a tool that returns a very large ledger. Both designs below leave the agent holding one line, and they differ in whether the ledger ever enters its context.

**Design A: collapse after use.** The agent calls the tool itself, and client code later rewrites old tool results:

```python
def keep_extract(content):
    if len(content) < 2000:
        return content
    rows = content.count("\n")
    return f"[claims ledger: {rows:,} rows reviewed; full listing dropped after use]"
```

The length test spares small results and replaces only the bulky ones. The ledger is carried until the prune happens. On models that run a preserved thinking check, this rewrite invalidates later thinking blocks and can get the next request rejected, unless those blocks are dropped too.

**Design B: delegate first.** A subagent, meaning a nested messages loop with a separate context, calls the tool, absorbs the ledger, and hands back a single line. Its task reads:

```python
task = ("Call search_precedents (state CA, type collision) and report the row count "
        "and median payout in one line.")
```

The reply, stored in `extract`, is written into the opening message of the orchestrator (the parent loop), which never calls the tool:

```python
opener = f"Precedents (from subagent): {extract}"
```

**Measured result for Design B.** The Claude Cookbook's cost optimization notebook, published August 9, 2026, ran the lookup once on Haiku. The subagent peaked at 117,248 input tokens, while the orchestrator's largest context across three claims was 17,946 tokens. Subagent and orchestrator together cost $0.3978, which was 78% below the unmanaged loop.